**Checking that a Python MCP client works**

Seeing a server's tool definitions printed out is a quick sign that a custom Python client for the Model Context Protocol (MCP) is working. The Claude Academy course "Building with the Claude API" gets this output by running the client file directly, with a small testing harness at the bottom of it:

```python
async with MCPClient(
    command="uv", args=["run", "mcp_server.py"]
) as client:
    result = await client.list_tools()
    print(result)
```

The harness opens the custom `MCPClient` class with `async with`, as an async context manager, and asks for the tools through `list_tools()`.